June 16, 2025 is the deadline stated for the second-quarter 2025 estimated tax payment in a worked scenario about a freelance graphic designer who operates as a sole proprietor. Her summary, prepared April 24, 2025, attaches that deadline to a payment of roughly USD 15,700. The scenario is the quarterly estimate example that accompanies the tax-season-organizer skill in Anthropic's Small Business plugin.